# Code review: dashboard panels for Claude Code traces

The change under review defines four panels over Claude Code's beta OpenTelemetry spans, written as backend-neutral notes.

```text
1 provider split:  claude_code.llm_request, group by gen_ai.system
2 total input:     sum(gen_ai.usage.input_tokens + cache_read_tokens + cache_creation_tokens)
3 failed turns:    claude_code.interaction, status = ERROR
4 subsystem split: claude_code.llm_request, group by query_source
```

**Panel 1 will show a single group.** On the request span, `gen_ai.system` is always `anthropic`. Group by `gen_ai.provider.name`, present on Claude Code v2.1.300 or later. It is `aws.bedrock` for Amazon Bedrock or its Mantle endpoint, `gcp.vertex_ai` for Google Cloud's Agent Platform, and `anthropic` in all other cases.

**Panel 2 counts cache tokens twice.** `gen_ai.usage.input_tokens` already contains prompt cache reads and writes. The attribute that excludes them is `input_tokens`. Either sum `input_tokens`, `cache_read_tokens`, and `cache_creation_tokens`, or use `gen_ai.usage.input_tokens` alone. It needs v2.1.331 or later, as do `gen_ai.usage.output_tokens`, `gen_ai.usage.cache_read.input_tokens`, and `gen_ai.usage.cache_write.input_tokens`.

**Panel 3 will stay empty.** Interaction spans always end as `UNSET`. The spans that switch to `ERROR` on a recorded failure are `llm_request`, `tool.execution`, and `hook`, so count those.

**Panel 4 depends on a gate.** `query_source`, like `response.has_tool_call`, is gated by `ENABLE_BETA_TRACING_DETAILED`. Use `query_source_safe`, which is emitted either way. Expect values such as `repl_main_thread` and `agent.builtin.general-purpose`, with `:` rewritten as `.` and user-named agents merged into `agent.custom`.

```text
1 provider split:  claude_code.llm_request, group by gen_ai.provider.name
2 total input:     sum(input_tokens + cache_read_tokens + cache_creation_tokens)
3 failures:        llm_request, tool.execution, hook spans, status = ERROR
4 subsystem split: claude_code.llm_request, group by query_source_safe
```